# Federated agent access in Claude Tag

When Claude Tag works in a Slack channel, it acts under an agent identity of its own and not as any of the people in the channel. Federated agent access is the feature that lets this identity authenticate to an organization's systems. The agent presents a short-lived identity token signed by Anthropic, so no credential has to be stored in Claude.

The token is a JSON Web Token (JWT) that stays valid for 10 minutes. Its audience names the destination it is meant for. Its subject names both the organization and the agent:

```
wimse://identity.anthropic.com/org/<your organization ID>/agent/<agent ID>
```

Because every call carries a short-lived signed token, Anthropic holds no long-lived credential for the organization's systems. The organization has no key of its own in this arrangement that could leak or need rotating. The signing keys belong to Anthropic, which rotates them, and whatever verifies the tokens follows those rotations.

An organization's systems can accept the token through four connection types: Gateway, AWS role, Google Cloud identity and Authorization server. They differ in who receives the token, but they share one rule. The token establishes who the agent is, and the system on the customer's side decides what that agent may do there.

The feature runs in one direction only: Claude proves its identity to your systems. The reverse need, in which your own workloads prove their identity to the Claude API, is served by Workload Identity Federation on the Claude Developer Platform.

Federated connections work in Slack channels. They do not work in one-to-one direct messages from members who have connected a Claude account, because those conversations run under the individual's own account.